Rotating the **Beta token** of a research preview MCP tunnel in Claude Enterprise has an operational cost: the tunnel clients that use that token are disconnected. An Owner or Primary Owner takes this action when the token could be exposed, since rotation is the available remedy for a credential that has no **Revoke** option.